**Q: I'm seeing the same Claude API span twice in my tracing backend, and I suspect another one never arrived. Isn't delivery exactly once?**

No, and both things you noticed are possible. The Claude API sends OpenTelemetry spans to a destination (the OTLP endpoint you registered) with at-least-once semantics, so one span can show up multiple times. Deduplicate on the trace ID and span ID.

Delivery is also best effort. A span may be lost before it is delivered, and the API has no way to send that lost span again. If you count model requests or tool uses from these spans, remove the duplicates first and remember that the result can still be missing some.